**Q: How do I tell whether I've given Claude enough context?**

Try a thought exercise before you send the prompt to Claude: pretend that you are giving the same instructions to someone with no background knowledge about what you are asking. Read your text as that person would. Anything they would have to ask about is context worth adding.

Take the prompt "Draft the update for the Monday meeting." A newcomer wouldn't know which project the update covers, who attends the meeting, or what happened last week. Write those details into the prompt. The goal is a prompt that holds as much context as possible, and imagining an uninformed reader helps reveal what you assumed without stating.